Support staff at an airline keep getting the same ticket: an employee in one division says Claude Enterprise behaves differently for a friend in another division. A developer has already built a lookup showing organizations, members, roles and groups, but none of that tells an agent how each organization is configured.

The missing piece is the Compliance API's effective-settings endpoint. Where the directory endpoints describe who and what exists, this endpoint returns the data-privacy, security, and capability settings actually in force for one organization. Since each call covers one organization, the lookup requests it once for each division and shows the two results together.

The call uses a Compliance Access Key with the `read:compliance_org_data` scope; Admin API keys return 403 Forbidden. In the response, `organization_id` is the bare UUID, the same value as `uuid` from List organizations, so it matches the existing lookup directly.